Wei wants an experimental Claude Managed Agents environment to be visible only to his own account, and his request is rejected. The relevant argument is `scope` on the `anthropic_beta_environment` resource in the Anthropic Terraform provider, which is in public beta. It sets the environment's visibility and has two available values: "organization" makes the environment visible to all accounts, and "account" restricts visibility to the owning account only.

Wei belongs to an API organization, which explains the rejection. API organizations support only "organization", and "account" is rejected for them. His configuration can say so explicitly:

```terraform
scope = "organization"
```

The argument is optional. When `scope` is not specified, it defaults based on the organization type.